Marcus leads a customer support team of twenty. He wants everyone to be able to call on the same assistant inside Slack, without each agent linking a personal account.

Claude Tag fits this goal. It is the current product for Claude in Slack, and it gives a team one Claude identity that an admin sets up. It is available on Team and Enterprise plans, so Marcus should confirm that his company is on one of them. Installing the Claude app in the Slack workspace is one step, and setting up Claude Tag is what makes Claude answer there. Marcus asks his admin to do that setup, which happens once for the whole team. The Slack connector is a different tool: it lets Claude in claude.ai search Slack.